**Part 1 of the ip-legal cold-start interview: the practice-area mix**

Part 1 of the cold-start interview in the IP Counsel plugin (ip-legal, in Anthropic's claude-for-legal repository) is allotted 1-2 minutes. It opens by asking what the user's company does. The cold-start-interview skill calls this "the single most important context," on the ground that the playbooks of a SaaS vendor, a hardware distributor and a services firm are completely different. Typing a description is optional. The user may paste a link to the company website, its "about" page, its Wikipedia article or its latest 10-K, or may give one sentence on what is sold, to whom, and how (direct sales, channel, marketplace or subscription). A private-practice firm answers for the clients it does most of its IP work for.

The interview then asks which IP areas the user actually works in. Trademark covers clearance, prosecution, enforcement and brand watch. Patent covers FTO (freedom to operate), infringement triage and portfolio maintenance, though the plugin does not do claim drafting. Copyright covers registration, DMCA, licensing and fair use triage. Trade secret covers classification, misappropriation response and policy. Open source covers license compliance, copyleft obligations and outbound OSS. A final option selects all of the above.

These choices decide which of the plugin's skills become active. Trademark brings /clearance and /cd, patent brings /fto and /infringe, copyright brings /takedown, and open source brings /oss. A user who selects trademark and nothing else never sees the patent, copyright or OSS interviews.